With a shell open on the Compute Engine VM that drafts a marathon's runner newsletter, a developer wants to read, in plain JSON, what Google asserts about this machine's service account. No SDK is installed, only `curl` and `jq`.

Those two tools can fetch and decode the Google identity token that Workload Identity Federation (WIF) exchanges for a Claude API access token. The command runs from inside the workload:

```bash
curl -sS -H "Metadata-Flavor: Google" \
  "http://metadata.google.internal/computeMetadata/v1/instance/service-accounts/default/identity?audience=https://api.anthropic.com&format=full" \
 | jq -rR 'split(".")[1] | gsub("-";"+") | gsub("_";"/") | @base64d | fromjson'
```

`curl` asks the metadata server for a token with the audience `https://api.anthropic.com`, and `format=full` makes it include the `email` claim. The `jq` filter picks out the payload segment and prints it as JSON, ready to compare with the Anthropic federation rule.